Productivity gains of 30% to 50% were reported across multiple client engagements in which the work involved complex legacy codebases with no existing architectural context. The firm credited with helping clients reach those gains is Bain & Company. The range comes from the announcement of Bain's partnership with Anthropic, dated August 25, 2026, which offered it as an indication of what Claude models combined with Bain's experience can do.